An engineering consultancy produces wind-farm inspection write-ups with Claude Fable 5.1. A partner asks two questions before moving to Claude Fable 5.2: will the writing hold up, and is extra prompt text for reports worth adding?

On the first question, early testers rated Claude Fable 5.2's writing above Claude Fable 5.1's and similar in clarity to Claude Opus 5.5's.

On the second, Anthropic tested its "Communicating clearly" system prompt text, which tells the model to write for an intelligent but low-context reader. On agentic tasks, the text made Claude Fable 5.2's final reports less dense and reduced the number of semicolons. On workflow automation tasks, it shortened the model's sentences.

The consultancy's clients never see the tool calls or files behind a write-up, so the developer adds the text and adjusts it to those readers, possibly with instructions about length.